**I've been trying the contracts skill in Claude for Healthcare and went looking for its output. I assumed the folder would be named after the skill, so `~/.claude/data/healthcare/contracts/`. Is that right?**

No, the folder to look in is `documents/`. Anthropic's Claude for Healthcare plugin (GitHub repository anthropics/healthcare) stores local data at `~/.claude/data/healthcare/<component-name>/`, and its conventions file, `plugins/healthcare/CLAUDE.md`, specifies that the component is the *server's* name, not the skill's. The server behind the contracts skill writes to `documents/`, so with the default parent directory its data lands here:

```
~/.claude/data/healthcare/documents/
```

When you are tracking down local data for any skill in this plugin, start from the name of the server that the skill uses.